On a Wednesday morning, Claude stops for every department at Henrik's engineering consultancy at once. He checks several colleagues and finds that none has reached a personal limit. The firm pays for its Claude Enterprise usage in advance, and nobody has looked at the balance lately.

For a Claude Enterprise organization that prepays usage credits, the organization ceiling, the widest of the spend caps, is the remaining prepaid credit. When that credit reaches zero, usage pauses organization-wide until credits are added. Group caps and per-member overrides can't help, because neither lets anyone draw beyond the ceiling.

Adding credits is what ends the pause, so Henrik needs the person who holds the budget. This is also why, in an organization that prepays, the budget owner is on every ceiling change. The condition applies only where usage credits are prepaid.